A nightly job that writes product descriptions for an online furniture shop logs a 503 from Claude Platform, with a message saying the workspace's key could not be reached. The developer's script treats any key-related failure as fatal and stops the whole run.

Stopping is the wrong response to this error. `cmek_key_unreachable` is a 503 that means Anthropic couldn't reach the workspace's customer-managed encryption key (CMEK), the key the shop keeps in its own key management service. The recommended action is to retry the request, and the message itself says "Try again shortly." He changes the script so that this error leads to another attempt. If the failures continue, he checks that the key is available in the key management service, or he contacts Anthropic support.